Marcus is the Primary Owner of a Claude Enterprise organization whose 200 engineers use Claude Code with nothing stored. A few of them want to evaluate a Mythos-class model, but he is reluctant to alter the setup that everyone relies on in the middle of a release.

His organization uses Claude Code through Claude Enterprise with zero data retention (ZDR). Covered models (Mythos-class models and similar future models that Anthropic designates) require 30-day retention of prompts and outputs under a policy effective June 9, 2026, so using them means setting up retention. He has two routes. Anthropic is releasing controls in the admin console that let the Primary Owner change the retention setting directly. If he would rather leave the production org untouched for now, Anthropic can help him set up a separate sandbox org.